To reduce the chance that a teammate stumbles onto Claude Managed Agents session content while browsing the Claude Console, Claude Platform offers a workspace role with interface limits. It should not be relied on for security, because the API is unaffected: an API key or `ant auth login` gives the teammate everything a Workspace Developer can reach. The role is called Workspace Limited Developer.